**Checking which `CLAUDE.md` files a cloud session loaded**

Someone using Claude Code on the web who wants to confirm the `CLAUDE.md` files in effect for a cloud session got a way to see them on December 15, 2026, with version 2.1.348. Availability was limited to some cloud sessions. Where it was present, the list of loaded files came from running the `/memory` command.